**No key I generate seems right for managing MCP tunnels on Claude Platform. Which key type am I missing?**

You aren't missing one, because MCP tunnel management doesn't use an API key at all. The credential is an access token that carries the `workspace:manage_tunnels` scope, and you obtain that token through Workload Identity Federation. A scope is the permission label attached to a token, and this one covers managing tunnels. Trying more Developer API keys, whatever their type or scope, won't change the result. Point your tooling at Workload Identity Federation, get a token with `workspace:manage_tunnels`, and authenticate tunnel management with that token. Keep in mind that each tunnel is created inside a workspace.